Copying `https://menus.example.com:443/daily` from the browser bar into a rule seemed natural to a developer at a school catering company who wanted Claude to read menu pages. A host in a Claude Tag domain entry can't include a scheme, port or path, though; ports and paths have their own `match` fields, `ports` and `path_patterns`. The Claude Tag API is in beta for Claude Enterprise organizations only.

`hosts` accepts three forms. `example.com` matches exactly that host. `*.example.com` matches hosts beneath it at any depth and excludes `example.com` itself. To cover the main site and its subdomains, she lists both:

```json
{
  "match": {"hosts": ["example.com", "*.example.com"]},
  "action": {"type": "allow"}
}
```

The third form, `*`, matches every host. It is permitted only in an allow entry and only as that entry's sole host.